**External link confirmation and allowlisting**

External link confirmation is the modal that Claude users see for external links from a connector. A directory connector, which is an MCP server listed in Anthropic's directory after review, can allowlist destinations so that users skip the modal for those destinations. A custom connector, added to Claude by entering the server's URL, can't allowlist destinations, so it has no such way to skip the confirmation.